Claude Enterprise is described by Anthropic as having enterprise-level security features that meet many standards of highly regulated industry. On its page for government customers, Anthropic calls the product appropriate for government uses that don't require FedRAMP authorization. FedRAMP is a certification for cloud services, and Anthropic states that Claude Enterprise does not hold it today.